A cloud lead at an engineering consultancy connects the Claude Office add-in straight to the company's Foundry resource. Today everyone shares one fixed secret, and he would rather each person signed in as themselves.

A direct Foundry connection normally uses the resource's static `azure_api_key`. The `claude-for-msft-365-install` plugin also supports a keyless setup in which every user authenticates with their own Entra identity. He leaves `azure_api_key` out and builds the manifest like this:

```bash
node "${CLAUDE_PLUGIN_ROOT}/scripts/build-manifest.mjs" office manifest.xml \
  azure_resource_name=<your-foundry-resource> \
  entra_sso=1 \
  graph_client_id=<your-app-guid> \
  entra_scope=https://cognitiveservices.azure.com/.default \
  gateway_auth_source=entra
```

The scope points at Azure's Cognitive Services resource. Should he leave the old key in by accident, it has no effect: when `azure_api_key` and `gateway_auth_source=entra` both appear, the key is ignored.